# Worked example: a new laptop, a remote server and an old pull request

Priya uses Claude Code in iTerm2 on her laptop and also over SSH on a build server. Both installs are at version 2.1.129.

**Signing in on the server.** She runs `claude auth login` over SSH, and the browser callback cannot reach localhost. She pastes the OAuth code into the terminal instead. Claude Code 2.1.126 (May 1, 2026) added that route for environments such as SSH, WSL2 and containers.

**Fixing `/copy` on the laptop.** Inside tmux, `/copy` does not reach her clipboard. She runs `/terminal-setup`, which version 2.1.121 (April 28, 2026) changed to enable iTerm2's "Applications in terminal may access clipboard" setting so that `/copy` works, including from tmux.

**Listing gateway models.** For one project, `ANTHROPIC_BASE_URL` points at her company's Anthropic-compatible gateway, yet the `/model` picker does not list the gateway's models. A colleague on 2.1.128 sees them. The versions explain the gap: discovery from the gateway's `/v1/models` endpoint arrived in 2.1.126, was automatic through 2.1.128, and became opt-in in 2.1.129 (May 6, 2026). Priya opts in:

```bash
export CLAUDE_CODE_ENABLE_GATEWAY_MODEL_DISCOVERY=1
```

**Returning to earlier work.** A reviewer comments on a pull request that one of her Claude Code sessions created. She opens `/resume` and pastes the PR URL into the search box, which finds that session. Version 2.1.122 (April 28, 2026) introduced this lookup for GitHub, GitHub Enterprise, GitLab and Bitbucket.